# Reconnection checklist after moving Claude Science app work into Claude

Projects from the standalone Claude Science app can be copied into Claude, but connections and permissions have to be rebuilt in Claude Science (beta). Work through this list after adding your projects.

- [ ] **Connectors and storage.** Redo your connector sign-ins, custom connectors and cloud storage connections, where Claude supports them. On Team and Enterprise, an Owner usually adds a custom connector, and each member then connects with their own account.
- [ ] **Clusters and lab machines.** Connect remote compute again for GPU work and other large jobs. It is available on Pro, Max and Ultra, and on Team and Enterprise where it's offered, if the admin allows it. Remote control, which connects over HTTPS, is recommended, and SSH is the alternative.
- [ ] **Folders.** Add them from the + menu in the Claude desktop app.
- [ ] **Auto or Manual.** Choose one in the chat box.
- [ ] **Connector actions.** Select "Always allow" when Claude asks. The same choice is in Plugins or Customize > Connectors, whichever your sidebar shows. A Team or Enterprise admin may limit these permission options, including the two items above.
- [ ] **Modal.** Use the new Modal plugin from the Claude Directory. Your Modal account, images and data remain yours.
- [ ] **BioNeMo NIM.** Use the new NVIDIA BioNeMo NIM plugin from the Claude Directory.
- [ ] **Package mirror.** Mirror settings saved on your computer don't transfer. You can use a package mirror in the virtual machine on your own computer, which is where the Claude desktop app runs code by default on a Mac or Windows PC.